Figure 1, in the Page 1 layout of the initiating-coverage skill's report template in Anthropic's anthropics/financial-services repository, is a line chart of the covered company's stock price with a benchmark comparison. It spans 12-24 months. The template requires every chart in the initiation report to have a figure number and a source line, as its layout for this chart shows:

```
Figure 1 - [Company Name] Stock Price Performance
[Line chart showing stock price over 12-24 months with benchmark comparison]
Source: Company data, [Firm Name] estimates.
```